Two analysts split the work on a new stock: one builds the spreadsheet of forecasts, and the other estimates what the company is worth. The second asks for the numbers she needs gathered on a single sheet.

That handoff is part of the initiating-coverage skill in Anthropic's anthropics/financial-services repository, within the equity-research plugin. Step 7 of Task 2 (Financial Modeling) tells Claude to build a DCF Inputs tab, where DCF means discounted cash flow. Its purpose is to prepare inputs for the valuation done in Task 3. The template covers only the projection years, 2025E, 2026E, 2027E, 2028E and 2029E, while the balance sheet template also carries the actual years 2021A-2024A. DCF Inputs is one of the six essential tabs in the Excel model that Task 2 produces.